**Where to find hands-on practice for the Claude Agent SDK**

A group that wants to learn the Python Claude Agent SDK (`claude-agent-sdk-python`) by doing exercises can use materials split into two sessions. One session walks through a demonstration agent, and its files are under `01-guided-demo/`. In the other, called the breakouts, participants put together an agent for a use case they choose, working from `02-breakouts/`. Both folders belong to the repository named `anthropics/agent-sdk-workshop`.